Moving a car-dealership sales assistant to Claude Sonnet 5.6 produced 400 responses, even after the team relabeled its hosted lead-tracking service from `leads:prod` to `leads-prod`. New chats worked; resumed ones failed.

The assistant uses the MCP connector, the beta Messages API feature for remote Model Context Protocol (MCP) servers. On Claude Opus 5.6 and Claude Sonnet 5.6, the API checks server names, including those inside `mcp_tool_use` blocks sent back as history. Such a block records a tool call and carries a `server_name` field, and the resumed chats still held the old name there.

A name is rejected when it is empty, too long, or contains an unsupported character, such as the colon in `localhost:8080`. The 400 response has the error code `mcp_server_name_invalid`, and its message gives the limits. The migration guides for Claude Opus 5.6 and Claude Sonnet 5.6 cover renaming a server in a running conversation.